**Forks and the prompt cache in Claude Code**

A fork in Claude Code, a subagent that inherits the whole conversation so far, shares the prompt cache of its parent conversation. Its system prompt and tool definitions are identical to the parent's, so the first request it sends reuses what the parent already cached. A non-fork subagent has a separate cache. The consequence is cost: for tasks that need the same context, a fork costs less than a fresh subagent.